A `result` of `max_iterations_reached` tells a Claude Managed Agents (beta) client that grading is over for the current outcome, the task scored against a rubric. It is reported on `span.outcome_evaluation_end`, and no more grader cycles follow. The agent is not necessarily done at that instant: it may make one final revision before the session goes `idle`. The cap comes from `max_iterations` on `user.define_outcome`, which defaults to 3 and allows up to 20.